# Lint rules for beta values in Anthropic TypeScript SDK code

These four static checks look at the beta values that application code attaches to Claude API calls. A beta value is a dated string that reaches the server in the `anthropic-beta` header. Claude Managed Agents is in beta, while the Files and Skills APIs are not.

**Rule 1 (error): `scope_id` without `betas`.** Flag any `client.beta.files.list` call that has `scope_id` and lacks `managed-agents-2026-04-01`. Listing one Managed Agents session's files requires that header, and `client.beta.files` does not supply it.

```typescript
// flagged
client.beta.files.list({ scope_id: session.id });

// passes
client.beta.files.list({
  scope_id: session.id,
  betas: ["managed-agents-2026-04-01"],
});
```

**Rule 2 (error): the general header on a memory store call.** Flag `managed-agents-2026-04-01` wherever it is added to a `client.beta.memory_stores.*` call. Memory Stores have a header of their own, `agent-memory-2026-07-22`, and the SDK already puts it on each of these calls. The added value makes two, and the API answers a memory store request carrying both with a 400.

**Rule 3 (warning): `files-api-2025-04-14`.** This was the Files API's header during its beta and is no longer required. Requests that include it continue to work, which is why the rule only warns, but their responses use the old beta shapes.

**Rule 4 (warning): `skills-2025-10-02`.** The Skills API needs no beta header now. Leaving this value in place breaks nothing at request time, and the response arrives in the former beta shape.

Rules 3 and 4 should not auto-fix. Deleting either value stops the old beta shapes from being returned, so a person needs to check the code that reads the response.